**How much data an ad decision needs**

Anthropic's Small Business plugin includes an ad-manager skill whose diagnostics reference sets out how to read an ad account without fooling yourself. The file is `small-business/skills/ad-manager/reference/diagnostics.md` in the GitHub repository anthropics/knowledge-work-plugins, and it covers cutoffs, minimum data volumes and the meaning of each signal. It starts from two claims: small accounts produce noisy numbers, and "most bad ad advice is a two-week swing read as a trend."

To guard against that error, the reference attaches a minimum to each kind of decision. Pausing a campaign requires 30 days or 50 results, whichever comes first. A creative, meaning one version of an ad, can be declared a winner only after each variant has 1,000 impressions and 15 results. A trend in cost per result counts as real once it has moved in the same direction for 3 consecutive weeks. A brand-new campaign gets at least 7 days before it is judged, because platforms need a learning period. Budget moves between campaigns only after both have been running for 30 days.

When the data falls short, the skill tells Claude to say so, describe what the numbers look like so far, and state what it would want before changing anything. The reference supplies sample wording: "Two weeks and 9 leads is not enough to call this. Here's what it looks like so far, and what I'd want before changing anything."

Thin data also has a formal label. "No verdict" is a real campaign status, applied when volume is below these minimums or when there is no conversion tracking, and the reference considers it far better than a confident judgment on nothing.